**How does the Zoom plugin's RTMS summarizer keep track of who said what before it asks for a summary?**

The meeting summarization example in the Zoom plugin (anthropics/knowledge-work-plugins) gathers segments in the `onTranscriptData` callback of the `@zoom/rtms` client. It decodes the buffer as UTF-8, takes the speaker from `metadata.userName`, and records the time from the timestamp:

```javascript
const transcripts = [];

client.onTranscriptData((buffer, timestamp, metadata) => {
  const text = buffer.toString('utf8');
  transcripts.push({
    speaker: metadata.userName,
    text: text,
    time: new Date(timestamp)
  });
});
```

When a summary is due, the stored segments are joined into `speaker: text` lines, one per segment, to form the full transcript:

```javascript
const fullTranscript = transcripts
  .map(t => `${t.speaker}: ${t.text}`)
  .join('\n');
```